To get a scatter plot you can build and drag inside a Claude.ai chat, tell Claude three things. Say that you are learning linear regression and can do the formula but don't get it. Ask for something where you can mess with the data points yourself and watch what happens to the line. Add that you want to feel why one weird point can throw the whole fit off. A prompt with those parts is the Claude Academy example for getting an interactive regression canvas.